**Q: Which settings do I tune when my Zoom RTMS bot reconnects a few times and then quits?**

The RTMS Bot guide in the partner-built Zoom plugin names two. Increase `reconnect_max_attempts`, for example to 5 instead of 3, and increase `reconnect_base_delay_ms` if the network is slow. The guide files this symptom under "Frequent Reconnections".

In the guide's `ResilientRTMSConnection` class for RTMS (Real-Time Media Streams) bots, the bot gives up once `this.reconnectionAttempt > this.config.reconnect_max_attempts`. The base delay sets the exponential backoff between attempts:

```javascript
const delay = this.config.reconnect_base_delay_ms 
              * Math.pow(2, this.reconnectionAttempt - 1);
```

A higher maximum allows more attempts, and a higher base delay lengthens each wait.